**Which structured outputs problems won't show up in my error logs?**

*I run Claude Sonnet 4.6 in production and alert only on failed requests. What could slip past?*

Three things can arrive looking like success on Claude Sonnet 4.6, Claude Mythos Preview, and every other model versioned 5.5 or lower:

- A string `enum` or `const` value whose capitalization differs from your schema.
- An optional property that Claude skipped, even though the input had a value for it.
- An empty or invalid value where the schema has `"$ref": "#"` outside `$defs` and `definitions`.

None of them produces an error. The stop reason `schema_enforcement_failed` won't flag them either, since these models never return it. Catching these cases means inspecting the returned values in your own code.